Noor's prototype agent treats every Markdown file it finds as a set of instructions. It now lists a stray readme as if that were a capability, and she needs a firm test for what counts.

Agent Skills, the open standard for packaged agent instructions, gives one. During discovery, the agent looks within each skills directory for subdirectories containing a file named exactly `SKILL.md`:

```
~/.agents/skills/
├── pdf-processing/
│   ├── SKILL.md          ← discovered
│   └── scripts/
│       └── extract.py
├── data-analysis/
│   └── SKILL.md          ← discovered
└── README.md             ← ignored (not a skill directory)
```

Here `pdf-processing` and `data-analysis` are skills because each is a subdirectory holding `SKILL.md`. The loose `~/.agents/skills/README.md` is ignored, since it is not a skill directory. Noor changes her scan to match that exact filename inside subdirectories.